**Overriding memory toolset defaults for a single tool**

A memory tool can be withheld from Claude, or placed under a different permission policy, without changing what the memory toolset's `default_config` applies to the others. On a Managed Agents agent on Amazon Bedrock, a per-tool value wins over the default. The Anthropic Terraform provider exposes this in `anthropic_beta_bedrock_agent` through two optional attributes on entries of `tools.memory_toolset_20261030.configs`: the Boolean `enabled` and the object `permission_policy`.

```terraform
memory_toolset_20261030 = {
  default_config = { permission_policy = { always_allow = {} } }
  configs = [{
    name              = "memory_delete"
    permission_policy = { always_ask = {} }
  }]
}
```